**When zero data retention blocks access to certain models**

An organization with zero data retention (ZDR) enabled will find that some Anthropic models are unavailable to it, unless Anthropic has given that organization express authorization. Those models come with a requirement that data be retained for 30 days. Anthropic's name for the group of models carrying this 30-day retention requirement is Covered Models.